In a Slack thread at a freight company, dispatcher Ola had asked Claude to pull delivery confirmations from her email. Her teammate Ben replied in the same thread with a request of his own, expecting Claude to search the same inbox. It didn't, and he wondered whether something was broken.

Nothing was broken. Ola's task ran on her personal connector, a tool she had added to her own claude.ai account. In Claude Tag (Claude in Slack), when another person makes a request in the thread of someone's personal-connector task, that request runs with the access an admin applied to the channel, not with the original requester's connectors. Ben gets the Claude Tag connectors an admin attached to the channel, the same access as everyone who asks there. To use his own email, Ben adds it to his own claude.ai account and allows Claude to use it for his request.